**I've got Claude making a .pptx with an Agent Skill. How do I save it to disk in Python without breaking when no file ID turns up?**

Call the Files API through `client.files.download`, then use `write_to_file` on what it returns. For the missing case, set `file_id = None` before you search the Messages API response and put the download behind `if file_id:`. With the Python SDK and a current code execution tool version:

```python
file_id = None
for block in response.content:
    if block.type == "bash_code_execution_tool_result":
        if block.content.type == "bash_code_execution_result":
            for output in block.content.content:
                file_id = output.file_id

if file_id:
    output_path = Path(tempfile.gettempdir()) / "renewable_energy.pptx"
    file_content = client.files.download(file_id=file_id)
    file_content.write_to_file(output_path)
```

This version writes to the system temp directory, so your script needs `Path` and `tempfile` imported. When the loop finds no ID, the download is skipped.